**Checking payroll totals against the ledger at month end**

Seeing payroll figures next to the ledger's own record requires a connected payroll connector in Anthropic's small-business plugin. Every run then gets its own row, filled from `totals.gross_pay`, `totals.employer_taxes`, `totals.employee_taxes` and `totals.net_pay`. Contractor payments occupy a separate row whose net pay cell draws on `total.wages`, spelled with singular `total`. A total row completes the table. In the month-end-prep skill's close packet workbook, this comparison is the Payroll sheet.